**Decision guide: which Anthropic PHP SDK client to use on AWS**

A PHP application that calls Claude through AWS has three client classes to choose from in the Anthropic PHP SDK. Start by identifying which AWS offering the application uses.

**Is it Amazon Bedrock through `bedrock-mantle`?** Choose `Anthropic\Bedrock\MantleClient`. You construct it directly and pass the AWS region as the named argument `awsRegion`.

```php
use Anthropic\Bedrock\MantleClient;

$client = new MantleClient(awsRegion: $region);
```

**Is it Amazon Bedrock through `bedrock-runtime`?** Choose `Anthropic\Bedrock\Client`, the class for the `InvokeModel` API. Two static methods create it: `::fromEnvironment()` and `::withCredentials()`.

```php
$client = Anthropic\Bedrock\Client::fromEnvironment();
```

**Is it Claude Platform on AWS?** Choose `Anthropic\Aws\Client`, which sits outside the `Anthropic\Bedrock` namespace and is available in beta. It needs a workspace ID, which you either pass to the constructor as `workspaceId` or place in the `ANTHROPIC_AWS_WORKSPACE_ID` environment variable.

```php
$client = new Anthropic\Aws\Client(workspaceId: $workspaceId);
```

In these snippets, `$region` and `$workspaceId` hold your own values.

The third choice also affects your package list. `Anthropic\Aws\Client` requires `aws/aws-sdk-php` as a soft dependency, an extra package that this particular client relies on, so include it in the project when you target Claude Platform on AWS. The SDK's other beta client, `Anthropic\GoogleCloud\Client` for Claude Models on Google Cloud (Anthropic managed), has a parallel requirement on `google/auth`.